**Reference: The 12 tools of ICP MCP**

ICP MCP is the integration behind the Internet Computer listing on the Claude marketplace. It connects Claude to Internet Computer (ICP) applications and to Cloud Engines, and a person uses it with their Internet Identity to put questions to ICP apps and carry out actions across them.

The listing names 12 tools. Sorting them by how their names begin makes the set easier to remember.

| Name begins with | Count | Tools |
|---|---|---|
| `get_` | 4 | `get_app_principal`, `get_canister_api_doc`, `get_canister_candid`, `get_canister_oql_schema` |
| `icp_` | 3 | `icp_deploy`, `icp_deploy_upload`, `icp_oql_guide` |
| `canister_` | 2 | `canister_query`, `canister_update_call` |
| Anything else | 3 | `candid_syntax_guide`, `list_app_accounts`, `open_app` |

A few other patterns run across the groups. Two names end in `_guide`: `candid_syntax_guide` and `icp_oql_guide`. Two contain `deploy`, and two contain `oql`. The word `app` appears in `get_app_principal`, `list_app_accounts` and `open_app`.

The listing gives the tools by name only and describes the integration's abilities as a whole. By its account, a user can find apps along with the services they offer, read app data through queries, make updates that are authorized, and build and deploy new ICP apps, all without leaving the conversation. Two restrictions accompany those abilities: ICP MCP does not support financial transactions, and apps that already exist have to turn on agent access explicitly.